**`upstream.allowed_ips` in the Claude Enterprise MCP tunnel proxy**

`upstream.allowed_ips` is the proxy setting that lists the address ranges allowed for routes in a Claude Enterprise MCP tunnel. By default the allowed ranges are the RFC 1918 private ranges. For a route whose address falls outside them, add the narrowest range that covers it. The list replaces the default, so it also has to include the ranges that your other servers use.